To shut Inference hooks down fully in a Claude Enterprise organization, halting all checks and locking the feature's settings, go to **Data and privacy**. Coming back takes an extra step: restoring the feature leaves **Enforce verdicts** forced off, so the AI security server inspects nothing until enforcement is turned on again. Any tripped circuit breaker is cleared at that point too. The switch with this behavior is **Allow for your organization**.